Priya runs the catalogue team at an online furniture shop. Last night a colleague submitted several thousand product descriptions to Claude as one bulk job and left her only the job's ID. She now wants the generated text.

A bulk job of this kind is a Message Batch, part of the Message Batches API in the Claude API. Its results are fetched with a GET request to `/v1/messages/batches/{message_batch_id}/results`. The endpoint has one path parameter, `message_batch_id`, a string containing the batch's ID, so the ID Priya was given goes straight into the URL:

```bash
curl https://api.anthropic.com/v1/messages/batches/$MESSAGE_BATCH_ID/results \
    -H 'anthropic-version: 2026-10-21' \
    -H "Authorization: Bearer $ANTHROPIC_API_KEY"
```

She sets `MESSAGE_BATCH_ID` to the ID from her colleague and `ANTHROPIC_API_KEY` to her API key before running the command.